**What `auto` does with a tool call**

*New here. I see a permission type called `auto`. Does it mean "automatically approve", and will it show up on my bill?*

It means the server makes the decision, and approval is only one possible result. In Claude Managed Agents (beta), a tool call under the `auto` permission policy gets one of three outcomes: the server allows it, denies it, or asks you. `auto` is the policy to use for most tools. On Anthropic-hosted Claude Managed Agents, its checks aren't billed. The policy that runs calls with no check at all is `always_allow`. Because `auto` can run a call without approval, choose `always_ask` when a person must approve each call.